**Questions and Answers: Routing and Targeting Configs with the LaunchDarkly Plugin**

*What does the LaunchDarkly plugin connect Claude to?*
It connects Claude to the MCP (Model Context Protocol) server that LaunchDarkly hosts at mcp.launchdarkly.com. It also adds skills for CodeControl, which deals with feature flags in code, and AgentControl, which deals with configs for a user's agents.

*What is that combination for?*
The plugin's listing says the purpose is to let users control releases, experiments, and AI behavior in production without leaving their editor.

*What is an agent graph?*
An agent graph is a directed graph of configs. The configs are connected by edges, and the edges carry handoff logic. The plugin's `agent-graphs` skill creates and manages these graphs.

*When is `agent-graphs` the right skill?*
It is meant for building multi-agent workflows in which configs route to each other.

*How does that differ from `configs-targeting`?*
The `agent-graphs` skill deals with connections between configs. The `configs-targeting` skill deals with users: it configures a config's targeting rules, which control which variations serve to different users. A variation is one version of a config, such as one with a different model or prompt.

*Which targeting options does `configs-targeting` enable?*
It enables percentage rollouts, attribute-based rules, segment targeting, and guarded rollouts.

*Can these skills be called by name?*
Yes. The plugin's skills are available as `/launchdarkly:<skill-name>`, which gives these two commands:

```
/launchdarkly:agent-graphs
/launchdarkly:configs-targeting
```